**What does a clean Match look like, field by field, in the Compliance API Security posture daily check?**

Take the control `directory_sync_enabled`:

| Side | Values |
| --- | --- |
| Newest stored activity | `attested`, `accepted_risk`, `created_at` `2026-10-20T15:04:00.220114Z` |
| Endpoint response | `status` `failed_check_accepted_risk`, `state` `in_force`, the same time in `attested_at` |

Row 1 of the decision table has three conditions for an `attested`, `changed`, or `renewed` activity, and all are met. The `attested_at` equals the activity's `created_at`, the `state` is `in_force`, and the `status` pairs with the activity's value, since `failed_check_accepted_risk` pairs with `accepted_risk` while the attestation is in effect. The verdict is Match, so there is nothing to do.